Getting from authorization server metadata to a successful MCP response takes three steps: the client runs the OAuth 2.1 authorization flow, obtains an access token through a token request to the authorization server, and attaches that token to its requests to the MCP server. These are the closing stages of the sequence shown in Model Context Protocol proposal SEP-985, created 2025-07-16. Now Final, that proposal is retained as history, and any protocol changes made afterward are described in the current MCP specification.